Consent, data rights, breach notification and a DPO, meaning a data protection officer, are the four key requirements that Anthropic's Operations plugin records for EU data privacy. The framework they belong to is GDPR, one of five entries in the common frameworks table of the `compliance-tracking` skill in the anthropics/knowledge-work-plugins repository.